Pricing cached Claude API tokens depends on whether they were written or read. Tokens written for 1 hour bill at 2x the input rate, and tokens written for 5 minutes bill at 1.25x. Tokens read back cost only a share of base input, with the share varying from model to model. These are the prompt caching multipliers, and a cost calculation should fetch their current values from the pricing page rather than rely on remembered numbers.